To learn which published Claude artifact was taken down, whether it was deleted or unpublished, read the string identifier that the removal record carries in the Compliance API activity feed (GET `/v1/compliance/activities`). The same identifier can show up on several records, since a retried deletion can log the removal again. The field to read is `claude_published_artifact_id`, and the activity that carries it has the type `claude_published_artifact_deleted`.